Deletion of an organization, or the end of your access, of Security posture, or of the endpoint for that organization, are possible reasons to get repeated 404s from the Compliance API's Security posture endpoint after an earlier 200. First rule out that the Security posture page was turned off for the organization, by asking someone who has access to that page. Your Anthropic representative is the next contact if the page is still on. The daily check treats this as an organization that stopped answering and escalates it to a person one time.